**Shipping hook scripts through a ConfigMap or Secret**

Hook scripts delivered from Kubernetes to a Claude Code self-hosted environment (public beta, Team and Enterprise plans) need one setting on their volume. Suppose a ConfigMap holding your scripts is mounted read-only at `~/.claude/hooks/` on a Linux runner, the process that executes the sessions. With Claude Code v2.1.339 or later, sessions are seeded from that mount, and because the files are hook scripts, the volume should carry this file mode:

```yaml
defaultMode: 0755
```

The same value applies when the scripts come from a Secret instead.